A date on every source and a clickable hyperlink for every URL, never plain text: these two rules govern how Claude lists references at the back of an equity research initiation report. Entries are grouped by category. News articles form one group, industry reports from firms such as Gartner and Forrester another, and company materials like press releases and investor presentations a third. Earnings calls carry transcript links, while 10-K, 10-Q, DEF 14A and 8-K filings with the SEC carry EDGAR links. The resulting appendix is titled "Data Sources & References" and is specified in Task 5 of the initiating-coverage skill in anthropics/financial-services.